Each client of a marketing agency has its own workspace in the agency's Anthropic organization. One shared campaign-summary job must call the Claude API for all of them, and nobody wants to maintain a separate access rule per client.

Workload Identity Federation (WIF) turns the job's identity-provider JWT into a short-lived Anthropic token under a federation rule. Creating a rule requires one of two fields. Setting `applies_to_all_workspaces` to `true` enables the rule in every workspace in the organization, which suits the agency. The token exchange request must then send `workspace_id` to pick the workspace for each token.

The alternative is naming one workspace (`wrkspc_...`) in the rule's `workspace_id`. That workspace's quota, billing and rate limits then apply to tokens minted under the rule. It must belong to the same organization, and the rule's target service account must be a member of it.